A failed session on Wei's admin page reads `spawn-runner hook timed out after 60000ms`. He never typed 60000 anywhere, but his script does loop until an old workload with the same name disappears.

In a Claude Code self-hosted environment, which is in public beta on Team and Enterprise plans, the orchestrator gives the `spawn-runner` hook, the script that starts on-demand runners, until `--hook-timeout` to return, 60 seconds by default. The `60000` is that value in milliseconds. When a hook waits until the timeout ends, the orchestrator's log gets a `timed out after` line, and after 10 such requests in a row the session changes from **Queued** to **Failed**. Wei sees this exact text because his hook wrote nothing to stderr; otherwise the spawn error would be the stderr tail. He should name workloads from `CLAUDE_RUNNER_ORDER_ID` and exit once the workload is submitted.